Does tagging code need a separate branch for claude.ai projects that were archived? It doesn't, because their cost-reporting labels, called project tags, are read and set just like any other project's. This Python SDK request sets a tag the same way on an archived project as on an active one:

```python
client = anthropic.Anthropic()

project_tags = client.beta.organization.apps.projects.tags.update(
    "claude_proj_01KGp4eZNug9ri4kE35RSppq",
    tags={"team": "research"},
)
```

A tag counts in reports only from the time that it's set. The request uses the Admin API's project tag endpoints, in beta for eligible Claude Enterprise organizations.